**Claude ended its turn, async call still running. How long do I wait?**

You pick the limit. With async tools on the Claude API, Claude can finish a turn (`stop_reason` of `end_turn`, no tool call) while your slow tool is still working. Claude made no call to the wait tool in that response, so your application is simply waiting for a result to send, and it should set its own time limit for that.

Choose a value longer than your slowest tool takes. If your slowest tool needs 5 minutes, the limit belongs above 5 minutes. When the limit passes with calls still outstanding, end those calls instead of waiting further.